A changed GitHub username affects which authors Claude's PR Steward works for. An author you meant to skip can have PR Steward start on their pull requests, and an author you listed for it stops getting PR Steward starts. The fix is to enter the new username in the list that held the old one. That list is either **Runs for** or **Excluded users**, both under the **Steward** switch. **Excluded users** is also where you add any author PR Steward should skip.